# Decision Guide: Included Server or Another Option in the Customer Support Plugin

The Customer Support plugin in anthropics/knowledge-work-plugins pre-configures specific MCP servers in its `.mcp.json` file. According to the plugin's CONNECTORS.md, plugins are tool-agnostic, meaning that their workflows speak of categories such as support platform, CRM and chat instead of naming specific products, and any MCP server in a category works. Each category is written in the plugin's files as a placeholder that begins with `~~`. The questions below cover three of the categories.

**Where do your tickets live?** This is the `~~support platform` category.
- If the answer is Intercom, the plugin includes that server.
- If the answer is Zendesk, Freshdesk or HubSpot Service Hub, your tool is one of the three other options listed.

**Where are your help articles and internal answers kept?** This is the `~~knowledge base` category.
- Guru and Notion are both included servers.
- Confluence and Help Scout are the listed alternatives.

**Where is project work tracked?** This is the `~~project tracker` category.
- Atlassian (Jira/Confluence) is the server that the plugin includes.
- Teams on Linear or Asana will find those products among the other options.

**What if your tool appears in neither list?** Check whether it has an MCP server and whether it belongs to the category. CONNECTORS.md says that "any MCP server in that category works," so the servers in `.mcp.json` are pre-configured choices and not the only ones that can be used.